Before circulating a long proposal, an architect wants her firm's mark stamped across every sheet, and she already has that mark saved as a one-page PDF. The `pdf` skill in the research-agent demo of the anthropics/claude-agent-sdk-demos repository does this with pypdf, a Python library, by merging the watermark page onto each page of the document.

```python
from pypdf import PdfReader, PdfWriter

watermark = PdfReader("watermark.pdf").pages[0]

reader = PdfReader("document.pdf")
writer = PdfWriter()

for page in reader.pages:
    page.merge_page(watermark)
    writer.add_page(page)

with open("watermarked.pdf", "wb") as output:
    writer.write(output)
```

`PdfReader("watermark.pdf").pages[0]` loads the first page of the watermark file. Inside the loop, `page.merge_page(watermark)` combines it with the current page and `writer.add_page(page)` hands the result to the `PdfWriter`. Finally `writer.write(output)` saves everything to `watermarked.pdf`, a file opened in `"wb"` mode.